I run application security and care about code and dependencies. Which Claude Marketplace listings speak to that, and how do they differ?

Three partner listings on Claude Marketplace address it from different angles. Chainguard's listing is about securing the software supply chain, and it calls Chainguard "the trusted source for open source, built for engineers and AI agents." Checkmarx's listing says it helps find, prioritize, and fix vulnerabilities faster, using Claude-powered agents built for security and engineering teams. Rubrik Code Guardian's listing focuses on attack paths: it says the product finds the ones in your code that matter so that you can fix those first. These descriptions are the listings' own claims.